An IT administrator at a logistics firm sees which model Claude uses in each of the company's Slack workspaces and how it replies there, but she cannot tell where those two choices were made.

The Anthropic Terraform provider, in public beta, answers this through its `anthropic_beta_claude_tag_slack_workspaces` data source. Each workspace in `items` has `settings`, the values, and `sources`, the settings level each value comes from. The read-only blocks `items.sources.model` and `items.sources.reply_mode` cover the `model` and `reply_mode` values. Both have six nested attributes: `default`, `slack_channel`, `slack_default`, `slack_grid_channel`, `slack_parent_channel` and `slack_workspace`.

She sets `include_inherited` to `true`, so `settings` holds what applies once the organization's Slack defaults are taken into account.

```hcl
data "anthropic_beta_claude_tag_slack_workspaces" "all" {
  include_inherited = true
}

output "model_levels" {
  value = data.anthropic_beta_claude_tag_slack_workspaces.all.items[*].sources.model
}

output "reply_mode_levels" {
  value = data.anthropic_beta_claude_tag_slack_workspaces.all.items[*].sources.reply_mode
}
```